**Import map for a browser toolset driver**

Before writing a driver for the beta browser toolset in the Python or TypeScript SDK, sort the names you need by module. A driver is the class that operates the browser for Claude, and its types come from more than one place.

| What you need | Python | TypeScript |
|---|---|---|
| Base class, result types, context types | `anthropic.tools.browser` | `@anthropic-ai/sdk/helpers/beta/toolsets` |
| Member input types | `anthropic.types.beta` | `@anthropic-ai/sdk/resources/beta` |
| `ToolError` | `anthropic.tools` | `@anthropic-ai/sdk/helpers/beta/toolsets` |

One member signature therefore draws on two modules. `navigate` takes a `BetaBrowserNavigateInput` and returns a `BetaBrowserNavigateResult`. `screenshot` takes a `BetaBrowserScreenshotInput` and returns a `BetaScreenshotResult`. `left_click` takes a `BetaBrowserLeftClickInput` and has no result type to import, since it returns nothing. All three also receive a `BetaToolsetCallContext`, and each input includes a `tab_id` to pass to your backend.

`ToolError` belongs to the URL policy, the function that the SDK consults for `navigate` URLs. Raising it refuses the URL. The policy reaches the SDK through the driver's constructor, which forwards its options to the base class:

```python
from anthropic.tools import ToolError
from anthropic.tools.browser import BetaAbstractBrowserToolset20260801, BetaURLContext

class MyBrowser(BetaAbstractBrowserToolset20260801):
    def __init__(self, backend, **options):
        super().__init__(**options)
        self.backend = backend
    # members and state report omitted

def url_policy(context: BetaURLContext, url: str) -> None:
    if not is_allowed(url):
        raise ToolError(f"blocked: {url} is not on an allowed host")
```

In this sketch, `backend` is your wrapper around a browser automation library and `is_allowed` is your own check. You construct the driver with `MyBrowser(backend, url_policy=url_policy)`. The TypeScript constructor accepts `options: Omit<BetaBrowserToolsetOptions, "browserState"> = {}` and calls `super({ ...options, browserState: ... })`. With no policy at all, the SDK checks no URL.